To get named keys back in a nested object from Claude structured outputs, Python developers declare a nested Pydantic model and TypeScript developers use `z.object()`. Both state the keys up front. An open-ended map type gives a different result: the Claude Python and TypeScript SDKs turn it into an object schema with empty `properties`, which limits Claude's answer to `{}`. The types affected are Python's `dict` and Zod's `z.record()`.